Two storage dropdowns were filled in by a colleague who is now on vacation, and the developer inheriting a podcast show-notes generator has evidence for only one. Her test calls produced objects in the bucket, but those are Sealed Safety Data and don't show that Transcripts or Safety Cases arrive.

For a workspace using Enterprise Frontier Safeguards (EFS, in beta) on Claude Models on Google Cloud (Anthropic managed), Safety Case and Transcript storage is verified in the Claude Console. She opens the Workspaces page, selects the workspace, and looks under **Data retention** for **Cases, transcripts**, which should show her bucket.

If **Cases, transcripts** is missing or shows anything else, she contacts her Anthropic account team before sending real traffic. The setting matters to her team because, with EFS, reviewing Safety Cases is their job, and the 7 days to respond start when Anthropic sends one.